**Q: We run Claude Desktop on 3P with Microsoft Foundry and set `autoModeEnabled` to `false`. So with everyone in Manual mode, nothing asks Foundry to review what Claude does, right?**

That isn't correct for Claude Desktop 19.39161.1 or later. In those versions, a session in the Claude tab that runs in **Manual** mode asks your inference provider, here Microsoft Foundry, to review two things: the shell commands that Claude runs and the sub-agents that Claude starts. It does so even where `autoModeEnabled` (the **Allow Auto mode** setting) is `false`. The review also covers the runs of a scheduled task and any chat where advanced file analysis is on. Claude Desktop has no setting that turns this review off.